A developer for a landscaping company has a table of due times: weekly crew briefings and one-off reminders the assistant set for itself. The times pass and nothing happens.

Anthropic's November 13, 2026 guide "Building always-on agents" explains that a timer doesn't initiate a run on its own. A scheduler, usually a background service, polls the timer store at a fixed interval and fires anything due. On each pass it:

1. Scans the store and finds timers that are due.
2. Updates each by category: a follow-up (a deadline the agent set for itself) is marked done, and a schedule (a recurring task) has its due time moved to the next occurrence.
3. Adds an event to the event inbox, the durable list of events, and wakes the worker that starts runs.

He can build the scheduler himself or use a durable execution engine.